**Claude Platform on AWS: are the Managed Agents built-in tools offered there, and is the model list shorter than on the Claude API?**

They are offered, and the model coverage is the same. On both the Claude API and Claude Platform on AWS, the agent toolset is available through the Managed Agents API for all models, with beta status. The agent toolset means the built-in tools of Claude Managed Agents, such as `bash`, `edit`, `grep`, `web_fetch` and `web_search`. Be careful not to confuse Claude Platform on AWS with Amazon Bedrock. Bedrock is a separate platform entry with an exception of its own: Managed Agents is in beta there for all models too, but the web fetch and web search tools are not available on it.